A customer describes a leaking dishwasher in words for several turns, then attaches a snapshot of the error display. The appliance-repair app's request fails with a 404, seconds after the last reply worked.

With message threads (beta on the Messages API, header `message-threads-2026-08-12`), a continue request can return `thread_not_found` when its new messages add something the stored conversation can't take. The first image in a conversation that had none is one example. Compaction, which replaces earlier turns with a summary, leads to the same code in two cases: the previous response contains a `compaction` block, or the new messages contain one that has a summary.

The app recovers by replaying. It sends its own full copy of the conversation, including the new message with the photo, in a request with `"thread": {"type": "create"}`, `system` and `tools`, then continues from the new response `id`.